Automatic prompt caching is switched on in the Anthropic Python SDK by giving `client.messages.create` a top-level `cache_control={"type": "ephemeral"}`. Every request caches the conversation up to that point, and the following request reads the unchanged prefix. Appending a `role: "system"` message keeps this working, since earlier turns remain byte-identical. A conversation under the minimum cacheable prompt length, like this one, reports 0 for `cache_creation_input_tokens` and `cache_read_input_tokens` until it grows.

```python
client = anthropic.Anthropic()

response = client.messages.create(
    model="claude-opus-5-6",
    max_tokens=1024,
    cache_control={"type": "ephemeral"},
    messages=[
        {"role": "user", "content": "Draft a query for the orders table."},
        {"role": "system", "content": "From now on, write all SQL as parameterized queries."},
    ],
)
```